On the lab workstation where Dr. Okafor maintains a simulation written in Rust, she prefers to fetch a ready-made program herself instead of going through an installer or package manager. She still wants Rust code analysis in Claude Code, and she has no wish to compile the tooling.

The rust-analyzer-lsp plugin, a Rust language server for Claude Code kept in Anthropic's GitHub repository anthropics/claude-plugins-official, allows for this. Its README lists a manual download as one way to install rust-analyzer: pre-built binaries are available on the releases page of the rust-lang/rust-analyzer GitHub repository.

```
https://github.com/rust-lang/rust-analyzer/releases
```

Because the binaries are already built, Dr. Okafor opens that page and downloads one. This route stands beside the README's others: rustup (the recommended method), Homebrew on macOS and Linux package managers.